A team that runs its infrastructure on Google Cloud can keep both its Claude safety data bucket and its encryption keys with that provider. The keys, known as customer-managed encryption keys or CMEK, are held by Google Cloud KMS, while the bucket belongs to Google Cloud Storage. Those are the locations used by Enterprise Frontier Safeguards (EFS, in beta) on Claude Models on Google Cloud (Anthropic managed).